For busy professionals, Anthropic offers an app in which Claude makes the first move at work. Anthropic's description is that "Claude comes to you first as a proactive agent," with the word proactive referring to Claude being the one who approaches the user. The app built around this way of working is called Claude Duet.